An engineering director has a few days to judge a new AI model and cannot decide whether to trust test scores or her developers' impressions. Anthropic's February 9, 2026 article on early access to Claude Opus 4.6 described teams watching both: how the model scores on their benchmarks, and how it feels in practice. Anthropic said both matter and that they don't always tell you the same thing. On where to start, the article reported that Harvey, bolt.new, Shopify and Lovable took different approaches, from bringing in lawyers to building test apps, but shared one instinct when testing Claude Opus 4.6: throw the hardest problems at the model first.